# How to set up claude-tag-oncall for a team

These steps cover `oncall-init`, the setup skill of the claude-tag-oncall plugin for @Claude in Slack. Setup writes the team's section of the oncall memory, a shared set of notes that every channel in the workspace reuses.

**Choose the channel.** Go to the team's oncall / monitoring channel, the standing channel where its alerts land and the rotation talks. Make sure it is public. From a private channel the oncall memory is read-only, and setup will ask you to move.

**Ask in plain words.** The plugin's README states that there are no slash commands in Slack; an ordinary request to @Claude runs the matching skill. Either of these starts setup:

```
@Claude set up oncall
```

```
@Claude get ready for incidents
```

**Let other teams repeat it.** Every team runs setup from its own monitoring channel, and the runs add up in a single oncall memory. Nothing has to be re-run for incident channels, which pick the memory up through the `incident-init` skill.

**Record exceptions later.** Claude already picks up alerts that nobody asked about. When a channel or one particular alert should be left alone, go to the monitoring channel, ask @Claude to "update the oncall setup", and name what should be left alone. It restates the exception and saves it once you confirm.

**If setup has not happened yet.** The remaining skills, which cover handoffs, situation reports, investigation and postmortems, also work without it. They offer setup once if it hasn't been done.